**Proving that an agent's tool calls ran on your machine**

After setting up a self-hosted sandbox in Claude Managed Agents (beta), you want evidence that tools execute on your worker host. Kernel details identify the machine, so have the agent record them with a message such as:

```text
Write the output of "uname -a" to hello.txt in your working directory.
```

Then look on the worker host. With the worker started in `/workspace` on Linux, run `cat /workspace/hello.txt`. On macOS with `~/workspace`, use `cat ~/workspace/hello.txt`. If the text matches your own kernel, the agent's `uname -a` call ran on your host.